A platform engineer at a logistics startup has been asked to put a colleague's Claude Agent SDK agent on the company's Kubernetes cluster. He has started writing the deployment files from a blank editor and wonders whether working examples already exist.

They do. The Hosting cookbook for the Claude Agent SDK, a notebook walkthrough of hosting an agent, comes with deployable code for three targets: Docker, Modal, and Kubernetes. That code lives in the `claude_agent_sdk/hosting` directory of the `anthropics/claude-cookbooks` repository on GitHub:

```
https://github.com/anthropics/claude-cookbooks/tree/main/claude_agent_sdk/hosting
```

He can start from the Kubernetes code in that directory. A teammate who runs plain containers can take the Docker code, and one who deploys on Modal has a version there too. The accompanying notebook is `claude_agent_sdk/07_Hosting_the_agent.ipynb` in the same repository.